A media company owns a sports-scores app whose team has its own claude.ai organization beneath the company's parent organization. A security lead with a senior role in the parent tries to look at the app team's security review and cannot see the page.

Three checks explain most of what can block the Security posture page here. First, Security posture must be available to the app team's organization, since no role opens the page otherwise. Second, the member must hold the role in that organization itself, and a role in the parent organization does not count. Third, the role must grant qualifying access: **Owner**, **Primary owner**, a custom role with **Owner access**, or a custom role set to **Can manage** or **Can view**. A member whose roles grant none of these cannot see the page.

The fix for the lead is a qualifying role held in the app team's organization.